Five million tokens read from the prompt cache cost $1 USD on Claude Fable 5.2 or Claude Mythos 5.2, against $40 USD for five million tokens at the base input price of $8 per million. Putting tokens into the cache costs more: $10 per million for 5-minute writes and $16 per million for 1-hour writes. The $0.20-per-million rate applies to hits and refreshes, together called cache reads, and equals 0.025 times base input, as on Claude Fable 5.1 and Claude Mythos 5.1.